A data engineer is designing an inventory table of her company's agents and has to decide on its columns before writing any Terraform. She needs to know what details come back for each agent.

The `anthropic_beta_bedrock_agents` data source in the Anthropic Terraform provider (public beta) returns agents in `items`, and every entry has eight read-only attributes:

- `id`, the agent's unique identifier
- `name`, its human-readable name
- `model`, the model that it uses
- `resource_arn`, the ARN of the agent itself
- `version`, a number that starts at 1
- `created_at`, `updated_at` and `archived_at`, which are strings recording times

Since `id` is the unique identifier, it suits the table's key, while `name` suits display.

```hcl
data "anthropic_beta_bedrock_agents" "inventory" {}

output "names_by_id" {
  value = { for a in data.anthropic_beta_bedrock_agents.inventory.items : a.id => a.name }
}
```

Her columns for `resource_arn` and `archived_at` must allow nulls.